Devon, an IT administrator at a Claude Enterprise organization, is scripting a nightly export of employees' progress in Claude Academy courses. He has several keys stored in his password manager and isn't sure which one the job needs, or how to attach it to the request.

For the beta List Academy Enrollments endpoint of the Claude API (`GET /v1/organizations/academy/enrollments`), the accepted credential is an Admin API key with the `read:academy` scope. Devon stores that key in the `ANTHROPIC_API_KEY` environment variable and sends it as a bearer token in the `Authorization` header:

```bash
curl https://api.anthropic.com/v1/organizations/academy/enrollments \
    -H 'anthropic-version: 2026-10-21' \
    -H "Authorization: Bearer $ANTHROPIC_API_KEY"
```

A correctly scoped key helps only in a Claude Enterprise organization. The endpoint is unavailable to Claude Platform (Claude Console) organizations and to organizations with HIPAA readiness enabled.